Choosing the wrong model, prompt or configuration for a Claude API application can happen with full apparent support from the data, since flawed measurement still yields figures that look trustworthy. Iterating to push those figures higher, known as a hillclimb, makes matters worse: the misdirection is multiplied, the gains belong to an artifact, and there is nothing to ship. The cause is an unsound eval, which is why soundness is checked before an eval is trusted to pick a winner.